# Comparing four ways to run a batch of coding tasks on Claude Platform

A team runs every coding task on one Claude model at `high` effort and wants to spend less. Effort is a per-request setting with levels such as `low`, `medium` and `high`. The table sets out four alternatives, using Anthropic's test results.

| Option | Cost | Quality | Latency |
| --- | --- | --- | --- |
| Lower effort everywhere | On long coding tasks, `medium` about 30% to 52% below `high`; `low` about two thirds below | Up to 34 points lower, by task and model; 3.3 on one research agent | Faster |
| Re-run only failures at higher effort | About 40% below all-`high` | Same pass rate or slightly better | Second attempt on failed tasks |
| Add an advisor (a second model alongside the first) | About 2.1 times the model alone | Small coding gain that may be chance; a loss on chart reading | About 1.4 extra calls per coding attempt |
| Orchestrator with subagents one model down | About a third below its model alone at default effort | No measurable loss | Up to 25 subagents at a time |

The first two rows show a useful contrast. Dropping effort across the board can save more, but the quality cost ranges widely. Starting lower and re-running what fails kept the pass rate of an all-`high` run.

The orchestrator row, where one model delegates subtasks to others, has a condition attached. It was measured on work larger than one context window, with Claude Opus 5.5 directing Claude Sonnet 5.5 subagents. If the team's tasks are routine, it needs to measure that case before adopting the pattern.